**`drop_block_probe.py --self-test` says `NOT WIRED`. Where do I look?**

That message means a deliberately edited conversation came back with no dropped thinking block, so the Claude API's preserved-thinking prefix check did not run on the request. Work through these causes:

- The model id is wrong. The check applies only to models with preserved thinking, such as Claude Fable 5.2.
- The platform doesn't offer the binding controls.
- The beta header (`thinking-binding-controls-2026-08-01`) is missing.
- The field is misspelled.
- A gateway or proxy between your harness and the API drops the `anthropic-beta` header or the `block_binding` field.

Rerun the self-test after each correction until the edited replay reports the drop.